A developer working on a newsletter-drafting tool creates a session for her agent, gets a successful response, and waits. No draft appears and no container seems to be running, so she adds a retry loop that creates the session again.

Nothing has failed. In Claude Managed Agents (beta), creating a session does not by itself start work or provision the sandbox, the container where the agent's tools execute. When the create call has no `initial_events`, the session is only registered. The sandbox comes up later, at the point when the session first needs it.

Retrying would merely register more sessions. If she wants drafting to begin from the create call, she seeds the session with `initial_events`. If she leaves them out, an idle session with no sandbox is the expected state right after creation.